Drone surveys of vineyards produce hundreds of images per flight, and an agronomy startup wants an agent to sort each batch using scripts from the team's GitHub repository. The first draft of the code uploads the images through an endpoint and attaches the repository to the session.

Claude Managed Agents on Amazon Bedrock (beta) supports neither step. There is no Files API, and GitHub repository resources are not available. Inputs reach the agent when the session is created: a new session names files and folders that are in the sandbox, the place where its tools run.

When the sandbox is Amazon Bedrock AgentCore Runtime, the session can also name files and folders in Amazon S3 buckets. The startup uses AgentCore Runtime, so it puts a flight's images and a copy of the scripts in a bucket and names those folders in the new session.